**`repeat` and `duration`: numeric ranges in computer use**

`repeat` and `duration` are the bounded numeric inputs of `computer_toolset_20260801`, the Claude API computer use toolset. `repeat` is optional on `key`, runs from 1 to 100 and defaults to 1. `duration` appears on `hold_key` and on `wait`, is given in seconds and goes up to 300. `wait` delays the next action, for instance while an application loads.

```json
{
  "type": "tool_use",
  "id": "toolu_...",
  "name": "wait",
  "toolset_name": "computer",
  "input": { "duration": 5 }
}
```